**Why a custom project directory name may be ignored**

One fixed folder name used under the default `~/.claude` storage would pool all of your projects' transcripts and auto memory together, since a chosen name stays constant whichever directory you work in. Claude Code avoids this by honoring a custom name only when storage has also been moved with `CLAUDE_CONFIG_DIR`. Leave that variable unset, and `CLAUDE_CODE_PROJECT_DIR_NAME` (available from v2.1.234) is disregarded.

```bash
CLAUDE_CONFIG_DIR=/srv/tenant-a CLAUDE_CODE_PROJECT_DIR_NAME=work claude
```